A freelance developer is building a Zoom app for a client. Today he needs notifications switched on once, and later he expects his code to change which notifications arrive. He wonders whether to click through a website or write a script.

The webhook subscriptions reference in the partner-built Zoom plugin, part of Anthropic's knowledge-work-plugins repository on GitHub, describes both routes. An event subscription tells Zoom which events to report and which endpoint to notify. The first route is the Zoom Marketplace portal, which the reference marks as recommended for setup; there the settings sit under Feature → Event Subscriptions in the app. The second is the Webhook Subscriptions API at `/webhooks/options`, intended for programmatic management. For the developer, that means the portal for the initial configuration and the API for changes made from code.